Custom cron expressions became supported for scheduling local routines in the Code tab of Claude Desktop with v1.15962.0, released on 2026-06-25. From that version, a user setting the schedule of a local routine could write it as a cron expression of their own. The release note named local routines specifically.